**Q: The `doctor` output from our Claude Enterprise MCP tunnel client mentions the forward proxy for one `relay.anthropic.com` hostname but not the other. What should I look at?**

Both hostnames need a `path` line that names the forward proxy, so the check hasn't passed. Take these steps:

1. Set the forward proxy's address for the tunnel client. On Helm, the address goes under `tunnel.client.extraEnv`.
2. Remove any `NO_PROXY` entry that matches the affected hostname.
3. Apply the change to the stack.

Then run `doctor` again. Keep the direct route to Anthropic open until it passes, because a client that connects directly loses its connection when that route closes.